**Why the MCP development skills work across agents**

Any coding agent that implements the open Agent Skills standard can use the skills in the `mcp-server-dev` plugin, because their files follow that format. While helping to build a Model Context Protocol (MCP) server, the agent pulls in supporting material such as manifest schemas, widget templates, auth flows or tool-design patterns on demand. That material sits in a folder named `references/`, which every skill in the plugin ships alongside its `SKILL.md` file.